**Q: Claude needs the session start time, but putting it in my system prompt kills prompt caching. Do I have to drop it?**

Keep it and move it. Claude API prompt caching needs a byte-stable static prefix, so volatile content goes below the breakpoint, the marker that ends the cached part. Freeze the system prompt with an explicit `cache_control` marker and put the timestamp in the user turn, as in this Python SDK call with your own variables:

```python
r = client.messages.create(
    model=MODEL,
    max_tokens=512,
    tools=TOOLS,
    system=[{"type": "text", "text": SYSTEM_PROMPT, "cache_control": {"type": "ephemeral"}}],
    messages=[{
        "role": "user",
        "content": f"[session_started={datetime.now().isoformat()}]\n{question}",
    }],
)
```

The same information reaches the model, and the static content is no longer reprocessed at full input price on each call.